The app tools interaction model, described as the WebMCP approach, is the subject of an experiment by the MCP Apps Working Group, which maintains the interactive user interface extension for the Model Context Protocol (MCP). The group's charter (initial version 2026-05-21) lists the experiment as In Progress, championed by @ochafik. A separate workstream on dynamic resource content and non-HTML hosts is only at Draft status, with @liady and @idosal as champions.